Customers of a recipe app keep reporting odd search results, and Aisha, the engineer on call, wants to run a few searches against the stored data herself to see what comes back.

She has the Pinecone plugin for Claude Code, which includes a slash command for searching Pinecone indexes interactively:

```
/pinecone:query
```

When she runs it, she specifies an index name and a namespace, the name of the section of the index she wants to search. She may also specify a reranker, which reorders results, but that choice is optional. The plugin's listing presents the command as a way to explore indexes quickly. Aisha can run a search without a reranker, then run it again with one, and compare the two sets of results, all from inside Claude Code.